Kwame is a QA engineer handed a colleague's terminal chatbot, and he needs to know what a healthy launch looks like before he writes his test notes. The program is the client from the Rust version of the Model Context Protocol (MCP) "Build an MCP client" tutorial.

Startup has three stages. First, the client starts the MCP server named on the command line and connects to it. Second, it prints the negotiated protocol version and the tools available from that server. With the quickstart weather server, the line looks like this:

```text
Connected over protocol 2026-07-28 with tools: ["get_alerts", "get_forecast"]
```

Third, it opens an interactive chat session in which Kwame can enter queries, see tool executions and get responses from Claude. Without an `ANTHROPIC_API_KEY`, the client stops after the connection line and prints how to set the key.